**Can I inspect thinking blocks and delete only those that mention the secret?**

*I scrubbed a credential from a Claude conversation's messages. Wiping reasoning wholesale feels wasteful. Or could the API just skip the stale blocks for me?*

Neither works. You can't read or edit what is inside these blocks, and any of them can repeat the removed text. After removing a secret, personal data or injected text, delete every `thinking` and `redacted_thinking` block that follows the first place it appeared. If it was in `system` or `tools`, delete them all.

The skipping you describe is `prefix_mismatch_behavior: "drop_block"`, which keeps requests succeeding by dropping blocks whose preceding history changed. It falls short here because those blocks remain in your stored history.